### Where to start debugging `access_denied`

**Asked with an assumption:** `access_denied` in Claude linked billing is always a customer-side problem, so I can route it straight to our support team, correct?

**Answer:** No. In Claude Platform OAuth linked billing (beta), two causes sit in your own app, and you should rule them out first.

1. Look at **Who can link**. If it reads "only" after your organization's name, nobody at all can link. Open the app's **Settings** tab, select **Any Claude user**, and click **Save changes**.
2. Check whether the app is live. If it isn't, a person missing from the **Test users** list can't link, and returning to your app yields `access_denied`. Add them as a test user, or publish the app.

Involve the customer only after both checks pass.